The actvox skill, part of the ActVox plugin for Claude, is meant for cases where a user wants Claude to read or update an ActVox workspace. That covers pages, databases, comments, files and assigned tasks. The skill uses the actvox MCP (Model Context Protocol) server. Its order of work is fixed in its description: it inspects first, and it writes only when the user asks.